**Claude Tag artifacts**

Claude Tag takes a Slack discussion and produces the artifact that the user names in the request. That can be a decision doc, a reply to send to a customer, a status memo, a filed ticket, a planning outline or a hosted web page. The word "artifact" has a specific meaning in Claude Tag: a generated document, page, chart or file that Claude posts or links in the thread so the team can use it. An ordinary chat reply from Claude does not count as one.